A developer at a car-rental company is rewriting the identity provider's discovery document so that Claude can sign members in to a fleet MCP server behind an MCP tunnel. While tidying, she considers dropping the lines that aren't URLs.

One of them has to stay. In split metadata, the Claude Enterprise method that gives browsers one hostname and Claude a tunnel hostname, the authorization server's document keeps `S256` in `code_challenge_methods_supported`. An excerpt for a route named `auth`:

```json
{
  "issuer": "https://auth.abc123.tunnel.anthropic.com",
  "authorization_endpoint": "https://sso.example.corp/authorize",
  "token_endpoint": "https://auth.abc123.tunnel.anthropic.com/oauth/token",
  "registration_endpoint": "https://auth.abc123.tunnel.anthropic.com/oauth/register",
  "code_challenge_methods_supported": ["S256"]
}
```

The issuer, token and registration entries move to the tunnel hostname, `authorization_endpoint` stays on a host that browsers can load, and the `S256` entry is left in place. She normally makes this edit in `/.well-known/oauth-authorization-server`.